Hana's draft charter for a new Model Context Protocol (MCP) Interest Group has grown long because she pasted in rules about meeting notices, notes and escalation. She is also stuck on a heading about decision rights, since her group only discusses.

SEP-2149, the MCP Group Governance and Charter Template (Final, created 2025-01-15), lets her cut both. A charter holds information specific to its group. The governance rules in Part 1 of the SEP apply to every group automatically and need no repetition, so the pasted rules can go. Template headings marked "(WG only)", such as Authority & Decision Rights, are required for Working Groups but optional for Interest Groups, and Hana may omit them. A Working Group must fill them in. SEP-2149 shows the template as accepted and does not carry changes made later.